A company that asks Claude about matters particular to its own business may find that Claude struggles, even though Claude excels at many other tasks. The remedy is to let Claude use material the company already holds, such as internal knowledge bases and customer support documents. With that material available, Claude answers domain-specific questions significantly better. The name for this approach is Retrieval Augmented Generation (RAG).